**Sonnet 5 token rates behind Anthropic's cost benchmarks?**

The Claude Sonnet 5 cost figures use $2 USD per million input tokens and $10 USD per million output tokens. Those are the rates applied in Anthropic's guide to optimizing for cost and intelligence on Claude Platform.

As a worked example, one million input tokens plus one million output tokens come to $12 USD at those two rates. An output token costs five times as much as an input token, so a Claude Sonnet 5 benchmark task that produces 100,000 output tokens carries $1 USD of output cost, the same as 500,000 input tokens at the $2 USD rate.